Three checks precede letting Claude run JavaScript in a browser that your application controls through the Claude API. The session must hold no credentials, since the script has the full privileges of the page. Your executor must implement the action. The task must need it. If any check fails, keep the default, which is off. If all three pass, enable the member tool `javascript_exec` in the `tools` entry for browser use:

```json
{
  "type": "browser_toolset_20260801",
  "configs": {"javascript_exec": {"enabled": true}}
}
```